**AWS GovCloud (US): order for enabling Claude models**

An AWS GovCloud (US) account needs two rounds of model enablement when it hosts Amazon Bedrock for Claude Desktop on 3P. The administrator enables the Claude models in the linked commercial AWS account first and in the GovCloud account second. AWS describes the procedure under the title "Access Amazon Bedrock foundation models in AWS GovCloud (US)".